An auction house's cataloguing tool reattaches to a running agent after a network drop and filters repeats by comparing message text, which wrongly discards two lots with identical descriptions. Events in a Claude Managed Agents (beta) session have IDs, and the reconnect pattern deduplicates on those. With the Python SDK, the tool opens the stream, lists the history inside the `with` block, and builds a set from it:

```python
with client.beta.sessions.events.stream(session.id) as stream:
    history = client.beta.sessions.events.list(session.id)
    seen_event_ids = {past_event.id for past_event in history}

    for event in stream:
        if event.type == "event_start" or event.type == "event_delta":
            continue
        if event.id in seen_event_ids:
            continue
        seen_event_ids.add(event.id)
        print(event.type)
```

A live event whose ID is already in `seen_event_ids` is skipped. Any other event is added to the set first and handled afterward. The first check passes over `event_start` and `event_delta`, as delta previews aren't enabled on this connection.